**How much each valuation method usually counts**

When three valuation results are blended into one price, the largest typical share, 40-60%, goes to discounted cash flow analysis, which measures fundamental value but rests on the accuracy of its projections. A share of 25-40% goes to trading comparables, a reading of current market sentiment. The smallest range, 15-25%, is for precedent M&A transactions, whose relevance is lower unless a deal is likely. These ranges are the typical weighting set out in `valuation-methodologies.md`, a reference of the initiating-coverage skill in the equity-research plugin of Anthropic's anthropics/financial-services repository.